**Lab exercise: two terminals, one Claude Managed Agents session**

*Goal.* See the same exchange twice, first as it happens and then as a record, using the `beta:` session commands of `ant`, the Claude API's command-line tool.

*Before you begin.* You need an existing agent and an existing environment. Start a session with `ant beta:sessions create`, passing their IDs, and note the session `id` in the output. The commands here use `session_01JZCh78XvmxJjiXVy3oSi7K`; substitute your own.

*Part 1, left terminal.* Open a live feed. Events are written to stdout one by one as they arrive.

```bash
ant beta:sessions:events stream \
  --session-id session_01JZCh78XvmxJjiXVy3oSi7K --format jsonl
```

*Part 2, right terminal.* Post a message. The value of `--event` is an event object: its `type` is `user.message`, and its `content` is a list of blocks, here a single text block.

```bash
ant beta:sessions:events send \
  --session-id session_01JZCh78XvmxJjiXVy3oSi7K \
  --event '{type: user.message, content: [{type: text, text: "Explain recursion in one sentence."}]}'
```

*Part 3, right terminal.* Wait until the agent has replied, then read the conversation back. One `--type` flag names one event type, so the flag is repeated to include both your message and the agent's.

```bash
ant beta:sessions:events list \
  --session-id session_01JZCh78XvmxJjiXVy3oSi7K \
  --type user.message \
  --type agent.message \
  --format auto
```

`--format auto` keeps the default interactive explorer from opening.

*Wrap-up questions.*

1. Which three commands are enough to drive a session from the shell? `create`, `send` and `list`.
2. What did `stream` add? A view of the session while it was running, which `list`, run after the reply, is not meant to give.